The Slack × Claude Managed Agents bridge, in `managed-agents/slack` of Anthropic's claude-quickstarts repository, is built on two webhooks. Slack calls `/slack/events` when a user @mentions the bot, and that payload carries `channel`, `ts`, `thread_ts`, `user` and `text`. Anthropic calls `/managed-agents/webhook` when a session goes idle, and that payload carries only the session ID. Neither payload contains the agent's output; both are signals with IDs.